The night before a parent meeting, a school principal finds that his presentation needs three more slides, one existing slide reads badly, and he suspects that some text boxes are sitting on top of images. He would like the new material to look like the rest of the deck.

These tasks line up with what Claude for Google Slides does. It is the Slides part of Claude for Google Workspace, an add-on in beta. For the missing material, it builds slides from the user's slides layout. For the weak slide, it edits what the user has selected, so the principal selects that content first. For the clutter, it flags overlapping elements. New slides are shown for review before he accepts them, and Anthropic says that Claude builds from the deck's theme.